"Is the time limit different because we're on AWS?" asks a developer whose farm equipment troubleshooting tool runs on Claude Platform on AWS. She is writing an internal runbook and has a blank next to the encrypted data that lands in her company's bucket.

The data is Sealed Safety Data, written by Enterprise Frontier Safeguards (EFS), in beta. It holds prompts, responses, and model reasoning, encrypted in Anthropic's format, and it exists for automated safety monitoring. With EFS on Claude Platform on AWS, her company brings its own storage, and Anthropic deletes prompts and responses promptly after the response has been generated and they are written to that bucket.

The value for the blank is up to 28 days after the request is sent. That retention period for Claude Platform on AWS matches the one on Claude Platform and on Claude Models on Google Cloud (Anthropic managed).